Hidden comments in Security posture in claude.ai are written answers saved with an attestation before data-handling settings blocked comments for the organization. The page does not show them, but two actions put them at risk. Clearing the attestation deletes its hidden comment. Attesting again to the same security control can delete it if the page does not refuse the save. An organization that might need the comment should contact its Anthropic account team before taking either action.